**Alerting question: which session status in Claude Managed Agents should page the on-call engineer when a run hits a problem?**

None of them is built for that job. A Claude Managed Agents session reports one of four statuses, `rescheduling`, `running`, `idle` or `terminated`, and no error status exists among them. Problems are reported as `session.error` events in the session's event stream, so your alerting code should read that stream and react when such an event arrives.

Watching the status field alone gives only indirect hints. `rescheduling` follows a retryable error, and `terminated` can follow an unrecoverable one, but `terminated` also follows ordinary completion. The `session.error` event is where the platform surfaces the error itself.